**Porting a Voyage AI embedding script from Python to TypeScript**

A team prototyped embeddings with the `voyageai` Python package and now rewrites the service in TypeScript, keeping its model API key from MongoDB Atlas. Raw HTTP requests are one possibility, but Voyage AI also maintains an official TypeScript client. For that client to work with the Atlas key, the team gives it the URL `https://ai.mongodb.com/v1`. The client option that receives this URL is called `environment`.